The commerce-evals skill, part of the commerce-builder Claude Code plugin in the GitHub repository anthropics/commerce-agents, lays out a run pattern for evaluating shopping and merchant agents. It names four occasions: every merge, work on a single flow, the choice or upgrade of a model, and production. Each occasion pairs what runs with what decides. Merges run the regression set against a pass threshold per set, flow work runs a targeted set, a model change runs everything, and production uses a judged sample of live traffic.